The `storage` body parameter of the beta Claude API endpoint Update Google-Managed Data Controls sets a user profile's customer-owned storage control for Claude on Google Cloud's Agent Platform. With `type` `"enabled"` (`BetaGoogleManagedStorageEnabledParams`), it turns the control on or changes its buckets while it is on. With `type` `"disabled"` (`BetaGoogleManagedStorageDisabledParams`), it turns the control off and removes every region's bucket from the settings:

```json
{"storage": {"type": "disabled"}}
```

When `storage` is absent from the request, the control keeps its current state.